Marisol runs a small pottery studio, and her homepage has looked the same since she set it up years ago. She wants a fresher look but has no designer and no clear brief, only the web address of the current page. She wonders whether Claude has a tool that can start from just that.

One option is Website Redesign & Landing Page Design, a plugin listed in the Claude marketplace on claude.com. Its listing describes it as "Website redesign and landing page design from a link." The starting point is a URL, which is what Marisol already has. She can open the plugin's page at claude.com/marketplace/plugins/website-redesign-landing-page-design, choose Add to Claude, and then give Claude the link to her studio's homepage.